The library has five years of old finals from Mei's Constitutional Law professor, and she has printed them all. She suspects there are patterns in what gets tested but has too little time to chart them before reading week. The exam-forecast skill in the Law Student Plugin, found in Anthropic's claude-for-legal repository, is built for this job:

```
/law-student:exam-forecast [class]
```

It analyzes past exams from the same professor and forecasts the upcoming one. Mei names her class in place of `[class]`. The plugin's first-run interview asks students to bring old exams, especially same-professor ones, so her stack is the right material. She should read the result with its limits in mind: the skill uses the marker `[UNCERTAIN — framing]` to note that a forecast is a weighting for study time, not a prediction.